**Agent worktrees supplied by a hook**

Agent worktrees in Claude Code can be provided by a WorktreeCreate hook. Version 2.1.281 made that setup sufficient for a command that had been limited to git repositories, so being inside a git repository is no longer the only place where it runs. The command that received this improvement is:

```
/batch
```